An escape-room venue runs a talking game master on Claude Opus 5.6, with every puzzle and hint in a long system prompt. The opening line must arrive quickly once players enter. Before each booked session, the developer can pre-warm the Claude API prompt cache, which stores a processed prompt prefix, using the Python SDK:

```python
client.messages.create(
    model="claude-opus-5-6",
    max_tokens=0,
    thinking={"type": "adaptive"},
    output_config={"effort": "high"},
    system=[{
        "type": "text",
        "text": SYSTEM_PROMPT,
        "cache_control": {"type": "ephemeral"},
    }],
    messages=[{"role": "user", "content": "warmup"}],
)
```

Setting `max_tokens=0` makes the API process the prompt, write the cache at the `cache_control` marker and return without a reply. The `thinking` and `effort` values here are examples. They should equal what the real game traffic sends, because both are rendered into the prompt, and different settings can write an entry that real requests never hit.